**`--output <path>` in an MCP Inspector load test**

In the MCP Inspector CLI, adding `--output <path>` to a `--load` run saves one NDJSON line (one JSON object per line) for every measured call. The file supports analysis that the load-test summary can't do: a histogram of your own, a scatter over time, or a join against server logs. The summary is still printed to stdout. Lines appear in completion order, and calls made during a warm-up are not written.

```bash
mcp-inspector --cli <server> --method tools/call --tool-name search \
  --tool-arg query=mcp --load --load-duration 30 --output calls.ndjson
```